Released June 30, 2026 as the next generation of the Sonnet model family, Claude Sonnet 5 (`claude-sonnet-5`) supported a 1M token context window and 128k max output tokens. It offered the same set of tools and platform features as Claude Sonnet 4.6, with a single exception: Priority Tier was not available on Claude Sonnet 5.